Support for optional features outside the core Model Context Protocol (MCP) is negotiated through capabilities in revision `2026-07-28`, by clients and servers alike. A party lists each extension under its identifier and pairs it with that extension's settings object. An identifier without a prefix is not valid, since identifiers MUST obey the `_meta` key naming rules with a mandatory prefix. The capabilities map that holds these entries is named `extensions`.